**Q: Does it matter how my GKE cluster does DNS when I set up sandboxes for self-hosted Claude Managed Agents? I'm not sure which options affect the chart.**

Two setups need an extra line in `cma-values.yaml`, the sandboxes chart's values file. The first is Cloud DNS for GKE, which Autopilot clusters use:

```yaml
gke: {dns: cloudDns}
```

The second is NodeLocal DNSCache, which also takes an address:

```yaml
gke: {dns: nodeLocalCache, kubeDnsUpstreamIP: <address>}
```

That address is the cluster IP of the `kube-dns-upstream` Service in the `kube-system` namespace. This command prints it:

```bash
kubectl -n kube-system get svc kube-dns-upstream -o jsonpath='{.spec.clusterIP}'
```

Find out which setup your cluster runs, add the matching line, and then install the chart.